**New display or existing display?**

Either one is acceptable when you prepare a machine for Claude to operate. You may create a virtual display for the purpose, or attach to a display that is already running; what matters is that Claude has a screen to interact with through your application. This choice opens any do-it-yourself implementation of the computer use tool on Claude Platform, ahead of writing action handlers or an agent loop for `computer_toolset_20260801`. The setup usually involves X Virtual Framebuffer, known as Xvfb, or a comparable technology.